**PayPal rate limits in review-reputation**

The gotchas file of the review-reputation skill, in Anthropic's Small Business plugin, says PayPal's disputes API throttles aggressively on date windows with many disputes. On the first rate-limit error, Claude is told not to retry silently. It skips PayPal, adds this line to the report's Sources section, and continues with the remaining connectors:

```
PayPal: rate-limited — not included
```

Claude also mentions that the user can try again with a narrower date window.